To let Claude filter for relevance while leaving it room to turn up something unexpected, a scientist can state three things. Consider "I'm a postdoc in an academic lab and my work focuses on why breast tumors stop responding to hormone therapy, using patient-derived organoids and live imaging." Loss of response to hormone therapy is the question, patient-derived organoids are the model system, and live imaging is the method. AI Fluency for Scientists (beta) on Claude Academy labels this amount of context "Just right."